# Readiness checklist for a Claude Code project

Run through these questions before creating a project in Claude Code Projects, the public beta feature in which Claude coordinates related tasks across parallel worker sessions called threads.

**Does your plan qualify?**
Pro, Max, Ultra, and Team plans do, and so does any Enterprise seat except **Lite**. On Pro, Max, or Ultra, open claude.ai/code/projects/browse and look for a **New project** or **New** button; "Page not found" there means Anthropic might not have turned Projects on for your account. Team and Enterprise organizations must have Projects turned on.

**Will the project work on code?**
If so, all three conditions must hold:

- The code is hosted on github.com. GitHub Enterprise Server, GitLab, and Bitbucket don't qualify.
- Your connected GitHub account has push access to the repository.
- The Claude GitHub App is installed on that repository.

**Does the work reach beyond the defaults?**
Threads that run in the cloud take their network access, environment variables, network secrets, and installed tools from the project's cloud environment. Common package registries are reachable from the default environment already. Review the environment only if tasks need another domain, a secret, or a tool that doesn't come preinstalled.

**Where will you work, and how will you start?**
Projects can be created and used at claude.ai/code, in the desktop app's Code tab, or in the Claude mobile app on iOS and Android. In the browser and the desktop app, pick one of two routes: the **New project** dialog when you're starting from scratch, or bringing over a cloud session that's already doing the work.